Cleaning up old render folders is part of an animation studio's nightly agent job, and one night the server refuses a delete command. The on-call engineer writes a retry that sends an approval for the refused call and gets an error back. That behavior is intended in Claude Managed Agents (beta). Under the `auto` permission policy, the server evaluates each call and denies those it rates as high-risk, and a client cannot override such a denial.

A `user.tool_confirmation`, the event that answers paused calls, is valid only when the call's `evaluated_permission` is `ask`. Sent for a call the server denied, it is rejected with a 400 error. The session keeps running, and the agent receives an error tool result. If the studio wants a person to decide on these commands, it configures `always_ask` on that tool.